Suppose an agent built on the Claude API has a history full of old tool results, and the developer wants them cleared according to a rule, with no summary written. Compaction (beta) is the wrong fit, because it replaces older turns with a summary from Claude. The same is true when the content to clear is old thinking blocks. The feature for both cases is context editing.